Network proxy settings for Claude Desktop on third-party (3P) deployments, such as `egressProxyUrl` and `egressProxyPacUrl`, cannot be set from the Enterprise Admin Console. An organization that manages the app from the console can still supply them, because the proxy keys are among the few that Claude Desktop keeps reading from another place on a console-managed device: the device's MDM profile, if it has one.